"Can a Sonnet model sanity-check the plan for us?" asks a developer at a wind-farm operator. Her maintenance-scheduling agent runs on Claude Mythos 5.1 (`claude-mythos-5-1`), and she currently copies its drafts into a separate call for review.

The built-in route is the advisor tool, in beta on the Claude API with the header `advisor-tool-2026-03-01`. The executor (the top-level `model` in a Messages API request) consults an advisor (the `model` in the `advisor_20260301` tool definition) while it generates.

Sonnet can't take that role here. With Claude Mythos 5.1 or Claude Fable 5.1 as executor, exactly four advisors are accepted:

- `claude-mythos-5-2`
- `claude-fable-5-2`
- `claude-mythos-5-1`
- `claude-fable-5-1`

No Opus, Sonnet or Haiku model qualifies, and neither do Mythos 5 and Fable 5. Naming one of them returns a `400 invalid_request_error` that identifies the pair.